**Review Checklist: Errors the k12-lesson-differentiation Skill Forbids in Math**

This checklist tests a differentiated math lesson against instructions that `references/math.md` gives Claude in Anthropic's `k12-lesson-differentiation` skill, which produces Below, At and Above versions of an existing lesson. A "yes" to any question marks a departure from those instructions.

**Obtaining the lesson**

- Was the teacher asked to share a lesson that had already been produced or discussed in the conversation? In that case, Scenario A, the lesson is to be used directly.
- Did work begin with no lesson present and no question asked? Scenario C requires asking first for a pasted lesson, a file, or the grade, topic and standard.
- Did an uploaded lesson (Scenario B) or a URL-linked lesson (Scenario B2) go unread, or were grade level, subject, standard, learning objective and lesson structure left unconfirmed?
- Was a lesson silently fabricated after an unreadable file, a failed fetch or unusable content? The required response is a clear error and a request to re-share, paste or upload.

**Preserving the standard under rule R2**

- Does any level fail to address the original standard or leave out one of its elements?
- Was the hardest case dropped from the Below worksheet? Below-level students most need to meet that case with scaffolds, and shrinking the standard's cognitive scope for them does not count as differentiation.
- Did At and Above receive an interesting real-world context while Below received procedural drill? All tiers share one scenario and one hook, and the supports are what differ. The file frames this as a matter of both rigor and equity.